**Q: Is there a way to let Claude work with my Fastmail account, or do I have to paste emails into the chat?**

Pasting is not the only route. Fastmail is listed in the Claude marketplace as "An MCP server for Fastmail customers and accounts." MCP is an open standard for how AI clients talk to external data and tools. Once Claude is pointed at Fastmail's MCP server, Fastmail says it carries out your requests against your real Fastmail account. The listing has an "Add to Claude" button and names tools that reach email, calendars, contacts and notes, such as `search_email`, `search_events` and `search_contacts`.